**Expressing log severity in MCP**

The severity of a log message in the Model Context Protocol (MCP) follows the syslog severities of RFC-5424. Eight strings are valid: `"emergency"`, `"alert"`, `"critical"`, `"error"`, `"warning"`, `"notice"`, `"info"` and `"debug"`. The schema type that groups them is `LoggingLevel`. Implementers should know its status before building on it: SEP-2577 deprecated `LoggingLevel` as of protocol version 2026-07-28, although the specification keeps it for twelve months at a minimum.